A message like `Installed 1.4.0, the newest that works on your version` is what a plugin author looks for to confirm that Claude Code falls back to an earlier tagged release. Producing it takes a Claude Code version outside the newest release's `engines` range but supported by the earlier release, and no older than v2.1.323. The marketplace must be added from its git host, and the plugin must be absent beforehand. With that in place, run `claude plugin install deploy-helper@your-marketplace`, substituting your own names.